**Which SDK versions take care of custom tool permission outcomes for me in Claude Managed Agents?**

The tool runners in Python SDK 2.16.0, TypeScript SDK 1.16.0, Go SDK 2.17.0 and later versions do. With one of those, you can drop your own code that inspects `evaluated_permission` on each custom tool call to decide whether to run it (`allow`), hold it for approval (`ask`) or skip it (`deny`).

One duty stays with you: for an `ask` call, your application still sends the `user.tool_confirmation` event that allows or denies it. Also check your installed version before you set a policy on a custom tool, since older tool runners can run denied calls. Managed Agents is in beta.